**I've run outbound for years and have watched tools invent funding rounds to fill an opener. My understanding is that Common Room's compose-outreach skill for Claude forbids that, and also holds back enrollment when there's no angle. Correct?**

Yes, on both counts. The skill, part of the partner-built Common Room plugin in Anthropic's knowledge-work-plugins repository, tells Claude: "Never reference a signal that Common Room or web search didn't return, and don't offer enrollment without a real hook." A hook is the signal that a message is built around, such as a community question the contact asked or a new hire wave. Enrollment means adding the contact to a sequence, which sends real outreach on that sequence's schedule. Without a real hook, Claude is told to leave that offer out.